The `AWS_REGION` environment variable picks the region in which the Enterprise Frontier Safeguards (EFS) Terraform setup creates your S3 bucket and KMS key. If it differs from the `region` variable, the apply stops. If the bucket ends up anywhere other than the region entered in the Claude Console, "Test setup" fails. Anthropic recommends us-east-1 unless the Console's command names another region. The apply creates nothing when the region is in AWS GovCloud (US), China or another separate part of AWS, or when any AWS account already owns the bucket name.